**`pause_turn`, `tool_use` and `max_tokens` in a subagent**

`pause_turn`, `tool_use` and `max_tokens` are the `stop_reason` values named in the subagent loop of Anthropic's Python orchestration mode example for the Claude API. A subagent is a nested agent loop for one subtask. `pause_turn` triggers another request, with the assistant content already appended. `tool_use` leads to tool execution. Anything else returns the joined text, and `max_tokens` adds a warning.

```python
if response.stop_reason == "pause_turn":
    continue
if response.stop_reason != "tool_use":
    text = "".join(
        block.text for block in response.content if block.type == "text"
    )
    if response.stop_reason == "max_tokens":
        text += "\n\n(warning: subagent response was truncated at max_tokens)"
    return text
```